# Briefing for a platform lead: what self-hosting Claude Managed Agents adds, and what it hands back

**Can we pick where model calls go?** Yes, and only on a self-hosted server. It can send them to the Claude API, to a cloud provider, or to a model gateway that we run.

**Can our identity provider control access?** With optional single sign-on, the server accepts tokens from an OpenID Connect identity provider and assigns roles by group. Clients that use the server API key aren't cut off, because that key keeps working.

**Can a downstream service tell our agents apart?** For MCP calls, yes. Agent tokens are short-lived and signed, and they travel with an agent's MCP calls so that the receiver can verify which agent made them.

**Can secrets stay out of the server's database?** The secret manager option stores the secrets of new vault credentials in our own secret manager. The word *new* matters when we plan the order of setup.

**What do we take on in exchange?** Cleanup of secrets. The hosted service purges secrets when a vault or credential is archived. On our server, a success response to an archive or delete request isn't evidence of removal: the request succeeds even when deletion in the secret manager fails. Someone has to look in the server's log for a failed removal, note the credential's ID, and delete the secret directly. A clean deletion may not be final either. In AWS Secrets Manager and Azure Key Vault, the deleted secret can be recovered until its recovery period is over.